The report for a Claude-powered stargazing Q&A app leads with verbosity, a number nobody on the team considers the main event. They care most about judged answer quality, and their eval has no pass/fail grade at all.

In eval hill-climbing, the run, change and rerun loop for Claude apps, the report picks its headline from the `metrics` list in `_state.json`. With multiple metrics, the headline is the first one of kind `binary`, or `metrics[0]` if none is binary. The team had listed verbosity first, and reordering fixes it:

```json
{ "metrics": [
    {"id": "quality",   "kind": "judge"},
    {"id": "verbosity", "kind": "float", "better": "lower"}
] }
```

Should they later add `{"id": "pass", "kind": "binary", "label": "Pass"}` anywhere in this list, `pass` would become the headline, because the first binary metric takes precedence over `metrics[0]`.